**Q: New to eval-driven tuning here. My Claude app keeps making one kind of mistake and I found the prompt line that seems related. Do I just rephrase it more firmly?**

Go deeper than the single line. In eval hill-climbing, where each round changes the app and reruns a fixed eval, the targeted failure behavior should be fixed at its root. That means rewriting the section of the prompt that causes the behavior, or adding the rule or capability that is missing.

The reason is measurement. Every eval has a noise floor, the score movement that happens by chance between runs, and a change with a smaller effect than that is kept or reverted largely at random. Fixing the root cause, rather than rewording a line, gives the eval an effect it can see.